An agency that wants web search, skills and administrator-managed connectors such as Microsoft 365 inside a FedRAMP High offering (FedRAMP certifies cloud services) can get them from Anthropic, with a trade-off. The feature set does not fully match Claude Enterprise: for example, users get neither mobile access nor a web-based experience. The offering with these features and limits is named Claude for Government.